License plates arrive in every style, so a parking-permit agent on Claude Fable 5.1 uppercases them and removes spaces before querying its database. The cleanup overwrites the model's tool call in the saved history, and a second helper trims the model's text.

Claude Fable 5.1 uses preserved thinking, in which the Claude API matches each `thinking` block against the messages before it. A changed earlier turn loses the later reasoning or fails the request. The normalized plate is fine for running the lookup, provided it lives in a separate copy. The history that goes back carries `tool_use.input` as the API produced it, and assistant text blocks stay untrimmed.

```python
import copy

# original_input: tool_use.input as received, left untouched in history
exec_input = copy.deepcopy(original_input)
exec_input["plate"] = exec_input["plate"].upper().replace(" ", "")
result = look_up_permit(exec_input)  # the app's own function
```